**Q: Is there a sample deck I can look at to see what a strip profile from Anthropic's investment banking plugin should look like?**

Yes. The fsi-strip-profile skill, part of the investment-banking plugin in Anthropic's anthropics/financial-services GitHub repository, names `examples/Nike_Strip_Profile_Example.pptx` as its visual reference. A strip profile is an information-dense company profile used in pitch books, deal materials and client presentations.

The skill directs Claude to that Nike deck for layout inspiration, and the colors are meant to change with the subject. Claude is told to adapt them to each company's brand, and the skill also requires researching a company's actual brand colors through web search before creating slides, without guessing or assuming them.